**I'm building a startup and I'm curious: what did the Founder stage at Code with Claude London: Extended cover?**

The Founder stage on 20 May 2026 featured founders and technical leaders from startups built on Claude. They were to walk through the bets they made, the road from prototype to first revenue, and their judgement calls. Anthropic framed the stage on its view that when anyone can build, the founder's edge is knowing what to build and sticking with it. Scheduled talks included "Teaching agents to learn from your team" by Petra Donka of Warp and "I built an entire music tech company with Claude" by Asep Bagja Priandana of Nanas Sound.